**Q: A coworker told me tool use came out the same day as Claude 3.5 Sonnet, back in June 2024. That's how I remember it too. Are we right?**

You're merging two separate releases. Tool use became generally available on May 30, 2024, and Claude 3.5 Sonnet became generally available on June 20, 2024, so tool use came first. These dates appear in a reference answer used in the Claude Cookbook's guide on retrieval augmented generation, published July 2, 2024. In that guide's recorded evaluation, a generated answer made the same mistake and put both releases on June 20, 2024. The judge model marked it incorrect because the two releases had different availability dates.